**Q: If I hash the text I fetched for a project document, should it agree with the `md5` value that the Claude Compliance API reports in the metadata?**

Yes, provided you compute it the same way. In `DocumentMetadataResponse`, the object for the `/metadata` endpoint, `md5` is the lowercase hex MD5 of the document content encoded as UTF-8. It matches the `content` field returned by the sibling content endpoint:

```
GET /v1/compliance/apps/projects/documents/{document_id}
GET /v1/compliance/apps/projects/documents/{document_id}/metadata
```

Take the `content` string from the first call, encode it as UTF-8, compute the MD5 and write the digest as lowercase hexadecimal. That string is the one to compare with `md5` from the second call.